**Giving credit to a correct paraphrase**

A reference summary might say that the subtenant pays rent monthly, while Claude's version says that payment is due from the sublessee each month. The words differ and the meaning matches. To score such a pair, a developer creates a vector for each summary and computes how similar the vectors are, with cosine similarity as a frequent choice. Higher values point to shared meaning and context. This evaluation metric is contextual embedding similarity.